**Code review: adapting the cookbook's vulnerability detection agent**

A teammate adapted the Claude Cookbook vulnerability detection agent (published April 22, 2026; Python, Claude Agent SDK) to run on a laptop against a C project the team owns. The proposed options for the find step, which searches for memory-safety bugs:

```python
find_options = ClaudeAgentOptions(
    model="claude-opus-4-7",
    system_prompt={"type": "preset", "preset": "claude_code", "append": ENGAGEMENT_CONTEXT},
    allowed_tools=["Read", "Grep", "Glob", "Bash"],
)
```

**Comment 1: `cwd` is missing.** That option points the agent at the directory it should work in. Set `cwd=str(TARGET_DIR)`, where `TARGET_DIR` is the source tree to analyze.

**Comment 2: `Bash` without a container.** The motive is sound: a production version would allow `"Bash"` so the agent can compile with `-fsanitize=address` and confirm each crash. That setup belongs inside a locked-down container, though, and this change has none. The notebook stays read-only for that reason. Please restore the cookbook's configuration:

```python
find_options = ClaudeAgentOptions(
    model="claude-opus-4-7",
    cwd=str(TARGET_DIR),
    system_prompt={"type": "preset", "preset": "claude_code", "append": ENGAGEMENT_CONTEXT},
    allowed_tools=["Read", "Grep", "Glob"],
    disallowed_tools=["Bash"],
)
```

One call, `query(prompt=FIND_PROMPT, options=find_options)`, runs it. `FIND_PROMPT` is the task prompt, and `ENGAGEMENT_CONTEXT` is the text recording the assessment's scope.

**Comment 3: severity copied forward.** The change description says the later triage step, which filters raw findings, will reuse the find agent's severity scores. The cookbook deliberately avoids that. Having triage re-derive severity independently costs little and catches overconfidence, so let it compute its own.